A market-research firm sends thousands of survey answers to the Claude API as a batch for summarizing. The results report no errors, yet when an analyst opens the spreadsheet, some rows have no summary. The import script treats every successful result as containing an answer.

That assumption fails for refusals, the responses returned when Claude declines a request. In a batch, a refused request has the result type `succeeded`, so a filter that looks only for failed results lets it through unnoticed.

The script needs a second check. For each result of type `succeeded`, it reads `stop_reason`, and any result whose value is `refusal` goes on a list of refused requests. The firm then resends the requests on that list, which gives the blank rows another chance at a summary.